**Server-side compaction, context editing and the memory tool**

Server-side compaction, context editing and the memory tool are Anthropic's first-party API implementations of three context engineering strategies. Server-side compaction implements compaction, which summarizes a long context window. Context editing includes tool-result clearing, which drops old, re-fetchable tool results. The memory tool implements memory, where the agent writes notes to persistent external storage. Because all three have first-party API support, a team can adopt them without building orchestration infrastructure.